**A certificate that runs out in three months**

Mei, a site reliability engineer at a ticketing company, keeps a calendar of expiring certificates. She is adding the one that secures Claude's connection to her internal tools, and she assumes that swapping it means a restart and a maintenance window.

That connection is MCP Tunnels (private beta), which lets Claude reach MCP servers in a private network. Its server certificate is valid for 90 days and must be renewed before it expires. In a Docker Compose deployment, Mei renews it with the `setup` service:

```shell
docker compose run --rm setup renew-cert --output=dir:/data
```

No manual reload follows. The MCP Gateway, the Anthropic-provided component that terminates the inner TLS layer, polls the certificate file every 30 seconds and reloads it automatically when it changes. An expired certificate is one of the things to check when a TLS handshake fails.